**Claude Opus 4.5 on Claude Models on Google Cloud (Anthropic managed)**

Claude Opus 4.5, ID `claude-opus-4-5-20251101`, is on the list of offered models but is marked deprecated. Its ID is the one the Claude API uses, as is every model ID on Claude Models on Google Cloud (Anthropic managed). The offering also keeps no separate timeline: it follows the Claude API's lifecycle schedule, so the Claude API's model deprecation dates are the ones to consult.